An unverified container image is easiest to catch before a Claude Enterprise MCP tunnel reaches the cluster. Every `image` entry in the chart's output needs a digest you have verified, apart from a forward proxy image built on a verified base, which carries the digest of your build. The output comes from `helm template`, run beside `values.yaml` and pointed at the verified version and digest:

```bash
helm template mcp-tunnel \
  oci://us-docker.pkg.dev/anthropic-public-registry/charts/tunnel:<chart-version>@<chart-digest> \
  -n mcp-tunnel \
  -f values.yaml > rendered.yaml
```

The file to review is `rendered.yaml`.